The final combined test of a cheaper setup for a museum audio-guide script generator has missed its quality bar. The app calls the Claude API, and its developer notices that the failed run's results hint at which setting to nudge. His plan is to mine those results, pick a neighboring setting and try again.

An eval-driven cost-reduction search rules this out. The last run, in which the chosen Claude model, effort level and prompt are tested together, is the joint confirm, and the conditions it must meet are its gates. When the joint confirm fails them, the confirm data is not material for a new round of searching. The correct outcome is an honest report of the best gated configuration. He writes up the strongest setup by the standard of the gates, states plainly that the combined candidate failed, and leaves the confirm results as a verdict.